A special education teacher attending an AI workshop has been to plenty of trainings where her notes ended up on loose paper and vanished within a week. She asks the facilitator how she can keep what she writes today.

Her session runs on the Claude Academy kit "AI Fluency for pK-12: Train the Trainer," so the facilitator points her to the learner workbook, found in the course's last lesson. Participants use the workbook to follow along with the session: they review the key points and work through the exercises as the workshop goes. When she is done, she can download her responses or print them, and either way she has a copy to keep after the session ends.